**Grouping Compliance API activities by source IP and client. Which entries carry those, and what do I join them to?**

Four actor types in the Activity Feed list `ip_address` and `user_agent` as key fields, and each has its own identifier:

| `actor.type` | Identifier |
| --- | --- |
| `user_actor` | `user_id`, `email_address` |
| `api_actor` | `api_key_id` |
| `admin_api_key_actor` | `admin_api_key_id` |
| `unauthenticated_user_actor` | `unauthenticated_email_address` |

One value needs special handling. On the memory activities `platform_memory_store_created`, `platform_memory_created`, `platform_memory_updated`, and `platform_memory_deleted`, an `ip_address` of `0.0.0.0` means that no client address was recorded. Treat it as missing data rather than as a source to group by. It also says nothing about whether the user or Anthropic performed the action.